One agent in Claude Managed Agents can put many agents to work, phase by phase, with the whole job carried out in the background. Such a job is a workflow run. No team is left out of this capability, since it is on for all of them, although the agent's `multiagent` configuration carries `workflows: {type: "enabled"}` to make use of it. The feature's name is dynamic workflows.